`sources` is a field in the response of Get Slack Workspace, the Claude API's beta Claude Tag endpoint at `GET /v1/organizations/claude_tag/slack_workspaces/{id}`. It names the settings level that each value comes from. The field does this in both modes of the endpoint: the default, where `settings` holds what the workspace stores, and `include_inherited=true`, where `settings` holds what applies in the workspace.